Support chat opens normally in Hana's language-school app, but her code never hears that a conversation has ended, so the screen keeps showing it as active. She works alone and wants a likely cause quickly.

The Contact Center iOS runbook in the partner-built Zoom plugin (anthropics/knowledge-work-plugins) maps this symptom in its fast decision tree. Missing events in a Zoom Contact Center iOS integration point to a listener that was registered too late or that detached unexpectedly. A listener is the code that receives the SDK's event callbacks.

Hana checks timing first. The runbook's lifecycle order says to get the channel service and register listeners/delegates before taking actions, so registration has to precede starting the channel UI. Next she looks for anything that detaches the listener mid-session. To confirm a fix, she runs the runbook's probe: listener callbacks should fire on switch and end events without stale state.